**The `.venv` in the reviewer's service directory**

`scheduled_review.py`, the Claude Cookbook's scheduled repository reviewer, runs under cron from a service directory that carries its own virtual environment with the Python Claude Agent SDK installed:

```
sudo mkdir -p /srv/reviewer && sudo chown $USER /srv/reviewer && cd /srv/reviewer
python3 -m venv .venv
.venv/bin/pip install "claude-agent-sdk>=0.2.140"
cp /path/to/scheduled_review.py .
```

This environment is needed because a notebook's `%pip install` reaches only the notebook's own environment, and cron runs whatever interpreter the command names. Create it with a `python3` of 3.11 or later. On an older interpreter the script fails at its first import.